At a public library, a reference librarian named Hana is often asked what people actually mean when they say "AI" and why an assistant seems to have a personality. She wants introductory material for herself before she tackles anything more detailed.

The opening part of the Claude Academy course "AI Capabilities and Limitations" is the place for her to begin. That part is called "Getting started", and it holds three lessons, listed in this order:

1. "Intro to AI Capabilities and Limitations"
2. "What We Mean by AI"
3. "How AI Gets Its Character"

The second and third titles match the two questions her patrons raise. Hana can open the course at academy.claude.com and take these three lessons first. The section listed after them is Next Token Prediction, the first of the course's four core topic sections.